On Claude Pro and Max plans, an artifact (an output made with Claude, such as a design, deck or doc) can be kept private or shared with anyone who has the link. A design or a deck can also be published as a public artifact. Publishing exposes only the artifact; the conversation behind it stays private. On the Free plan, a user can copy their work, download it, or publish it so that anyone with the link can view it.